**What's the endpoint for seeing every version of one of our Claude plugins?**

Use List Plugin Versions in Anthropic's Plugins API, which is open to Claude Enterprise organizations without HIPAA readiness enabled. The request is:

```
GET /v1/organizations/plugins/{plugin_id}/versions
```

Replace `{plugin_id}` with the ID of the Plugin you are interested in, a string that begins with `plugin_`. The versions come back in reverse order of age, so the newest version is at the top and older ones follow. Results are paginated, with 20 versions per page by default, so a Plugin with a long history may need several requests to read in full.